A checklist gates the final action of rolling self-hosted Claude Managed Agents back to a release that has workload authorization grants, the beta feature for agents' OAuth access tokens. Have you set `agent_identity.wag`? Has each lost or altered `wag` credential been replaced? Following a restore, did you redo post-backup deletions and again stop any agent whose access you had stopped? Once all of that is done, add the credential and authorization server hosts back to the `mcp` lists, `CMA_MCP__ALLOWED_HOSTNAMES` and any other setting that lost them.